The Ontra MCP Server, which lets users query their Ontra data from Claude and other AI tools, returns results that follow the permissions already set in Ontra. Ontra's Claude marketplace listing puts it this way: "Results respect your existing Ontra permissions, so users only see data they already have access to." By that description, connecting through Claude does not widen what a given user is able to see in Ontra.